**The Human Resources plugin is optional for debrief synthesis**

The Human Resources plugin for Claude Cowork supplies recruiting skills such as `/recruiting-pipeline`, but interview debrief synthesis, the workflow that turns interviewer scorecards into a brief for the hiring panel, does not depend on it. If an admin manages plugins and this one isn't available yet, the plugin step can be skipped. The prompt that asks Cowork to synthesize the scorecards works without the plugin.